**Now that I've added `task_budget`, can I stop caring about `max_tokens`? I mainly want to keep runaway generations from running up the bill.**

Keep both. A task budget, a Messages API beta, is only advisory: it gives Claude Opus 5.6 a token target to pace its agentic loop against, and it can be exceeded. For a hard cap on cost or latency, pair it with a reasonable `max_tokens`, the absolute per-request ceiling that prevents runaway generation. In Python:

```python
client = anthropic.Anthropic()

with client.beta.messages.stream(
    model="claude-opus-5-6",
    max_tokens=32000,  # enforced ceiling for this request
    output_config={
        "effort": "high",
        "task_budget": {"type": "tokens", "total": 80000},  # pacing target
    },
    messages=[{"role": "user", "content": "Triage the failing tests."}],
    betas=["task-budgets-2026-03-13"],
) as stream:
    response = stream.get_final_message()
```